**Streaming Claude's reasoning summary**

*What do I put in a streaming Messages API request to have Claude think and show me a summary of its reasoning? Python SDK.*

Set the `thinking` parameter to `{"type": "adaptive", "display": "summarized"}`. The `adaptive` type selects adaptive thinking, in which Claude determines whether to think, and `display` asks for a summary of the reasoning. Here it is on Claude Opus 5.6 with `max_tokens=20000`:

```python
client = anthropic.Anthropic()

with client.messages.stream(
    model="claude-opus-5-6",
    max_tokens=20000,
    thinking={"type": "adaptive", "display": "summarized"},
    messages=[
        {"role": "user", "content": "Plan a no-downtime move of a 2 TB orders table."}
    ],
) as stream:
    message = stream.get_final_message()
```

This version collects the finished message. To show the summary as events arrive, iterate over the stream and read the `thinking` field of each `thinking_delta`.